`event.content_block.type` tells Python streaming code which kind of content block is beginning in a Claude API response, with values such as `"thinking"` and `"text"`. In the Anthropic Python SDK it is read on events where `event.type == "content_block_start"`, the event that marks the start of a block. In this loop, `stream` comes from `client.messages.stream(...)`:

```python
for event in stream:
    if event.type == "content_block_start":
        if event.content_block.type == "thinking":
            print("\n[Thinking...]")
        elif event.content_block.type == "text":
            print("\n[Response:]")
```